**Reading a file's ID, size and expiry after a Claude API upload**

After a successful upload to the Claude API with `POST /v1/files` (the beta Upload File method), the caller gets back a description of the file. In the example 200 response, the identifier is `id` (such as `file_011CNha8iCJcU1wXNR6q4V8w`), the timestamps are `created_at` and `expires_at`, and the content is described by `filename`, `mime_type` and `size_bytes`. The remaining fields are `type` with the value `"file"`, `downloadable`, and `scope`, which nests an `id` and a `type`. The object's type name is `BetaFileMetadata`.